Dev, a solo founder, sketches a single in-chat panel for his event business with tabs for choosing a venue, viewing ticket sales and confirming refunds. Before writing it, he asks whether one large panel is the right shape.

The `build-mcp-app` skill, part of the `mcp-server-dev` plugin, advises against it. For MCP apps, which are MCP servers that also serve interactive widgets rendered in a chat iframe, its guidance is to keep widgets small and single-purpose: "A picker picks. A chart displays." It says not to build a whole sub-app inside the iframe and to split it into multiple tools with focused widgets. Dev's plan becomes three tools: a venue tool with a picker, a sales tool with a chart, and a refund tool with a confirm dialog.